**Q: We use plain gitlab.com, nothing self-hosted. Do I still need setup before adding a project as our Claude plugin marketplace? I got a message about no GitLab instance being configured.**

Yes. Every GitLab host, gitlab.com included, needs a GitLab configuration before it can serve an organization plugin marketplace on Claude Team or Enterprise plans. Without one, you see "No GitLab instance is configured for your organization yet. Add one in Organization settings > Git providers, then come back here." Add the configuration there first, then add the marketplace.

The hostname in the marketplace URL must also match a configured GitLab hostname exactly. If you see "This URL isn't on a configured GitLab instance," compare the two hostnames.